Worried that leftover files will confuse a retry, a developer at a pet food subscription service prepares to empty the stored-keys folder before initializing the connection to Claude again.

The folder should stay. Setup for a Claude Enterprise MCP tunnel keeps a certificate authority (CA) that it finds already stored, and the stored CA can be one that is already on the tunnel. What to preserve before running setup again depends on the deployment tool:

- **Helm and Argo CD:** the `mcp-tunnel` Secret, or the Secret named for the install if it has another name.
- **Docker Compose:** the `data/` directory.

On Docker Compose, `data/` is where the setup component writes its CA and the proxy's server certificate. The pet food developer leaves it untouched and runs setup from the first host's deployment directory. A research preview tunnel follows these rules from release 3.0.0.